**Q: How does Anthropic's `k12-lesson-differentiation` skill keep the math problems from drifting between the three worksheets, and where do students write their answers?**

The skill's math reference (GitHub repository anthropics/k12-teacher-skills) tells Claude to pull each problem from the shared data, one at a time, with this block followed by a workspace block:

```json
{"type": "from_shared", "key": "tN", "label": "N"}
```

Here N is the problem number, so Problem 2 uses the key `t2` and the label `2`. Each problem is pulled by reference and never re-typed, so its text is identical on the below, at and above worksheets.

Students write in the work space that follows each problem. That space is automatic, and the skill tells Claude not to add answer boxes for problems.